**Q: Who do I email about Claude API pricing? It's a small clarification about how something is priced, and going to a sales rep feels like overkill.**

Send it to support@anthropic.com, which is the address for additional questions about Claude API pricing. Sales handles a different kind of conversation: enterprise customers write to sales@anthropic.com about custom pricing, and organizations evaluating the API for enterprise use ask about a trial through claude.com/contact-sales. Two other places may answer you without an email. The most current prices are posted at claude.com/pricing, and the Claude Console offers usage tracking for your account.